**Gateway admin question: a developer is in both the platform group and the mobile group, and each has a pooled budget. Can I control whose budget gets charged first?**

You can. Claude Code 2.1.319 (November 6, 2026) added two settings to the Claude apps gateway for this situation: `admin.pooled_conflict_rule` and `admin.pooled_priority_order`. They set which pooled group budget, meaning a budget that a group's members share, pays first when one developer belongs to several groups. In your example, these are the settings that decide whether the platform group's pool or the mobile group's pool pays first for that developer. Both are configured on the gateway.